Every month a bookkeeper for a dental practice signs in to several vendor portals to look up account statements. The pages sit behind logins, so a tool that only reads the public web never sees them, and she wants the routine automated.

The component of the TinyFish plugin for Claude that fits is `tinyfish-authenticated`. It automates websites that the user is logged into, and it does so with two TinyFish features: Browser Context Profiles and Vault credentials. Its listing in the Claude marketplace says to use it when a task needs a signed-in session, and gives an authenticated website and an account portal as examples. That condition is what separates it from general browsing. The bookkeeper's vendor portals show nothing useful without a signed-in session, which makes `tinyfish-authenticated` the matching choice.